Because break-even headcounts, markup ranges for an employer of record (EOR), setup costs and timelines differ from one country and one provider to the next, no fixed numbers for them should be built into an expansion plan. Those questions go to tax/finance and the EOR provider instead. Claude receives this instruction from `international-expansion`, the international hiring skill in Anthropic's employment-legal plugin (claude-for-legal on GitHub).